A 400 error on creating a Claude Managed Agents session (beta) in a `limited` environment can come from the agent's MCP servers. If the agent declares one, for example the GitHub MCP server, and its host isn't listed in `allowed_hosts` (Java and PHP `allowedHosts`; C# and Go `AllowedHosts`), creation fails. List the host there, or switch the check off by setting `allow_mcp_servers` to `true` in the environment's networking. Other SDKs name that setting `allowMcpServers` (Java), `allowMCPServers` (PHP), `AllowMcpServers` (C#), or `AllowMCPServers` (Go).